**What's the exact name of the "context 1m" beta in Anthropic's Java SDK, and which release added it? I keep guessing the date suffix wrong.**

The identifier is `context-1m-2025-08-07`. It was added to the betas of the Anthropic Java SDK (anthropic-sdk-java) in version 2.5.0, released on 2025-08-12. The two dates are easy to mix up: the suffix in the beta name is 2025-08-07, while the SDK release that added it came out five days later. It was the only feature listed for 2.5.0, and it was added as a beta. Releases up to 2.4.0 (2025-08-08) predate it.